**tres-tx-story: the gas arrow**

In the flow diagram drawn by the tres-tx-story skill (TRES Finance plugin for Claude Code), the gas arrow is always vertical and points down from the bottom of the left wallet circle. It begins 2px below the circle's edge and is 55px long, where `node_centre_y` is the circle's vertical centre and 46 its radius. The label goes to the right of the line, and a small pill reading "network fee" is centred at x=90 below the tip.

```
x1 = x2 = 90
y1 = node_centre_y + 46 + 2
y2 = y1 + 55
Label: x=98, y=(y1+y2)/2, text-anchor="start"
```